An agent that should gather requirements and raise clarifying questions before it takes action can be steered that way in the Claude Agent SDK. A branding assistant that needs the user's preferences on colors and typography before proposing a plan is one example, and the SDK's TypeScript AskUserQuestion HTML previews demo does exactly this. The option that provides the nudge is the `plan` permission mode:

```ts
permissionMode: "plan", // nudges Claude to ask before acting
```